Callers to a restaurant's phone-booking assistant, built on the Claude API, hear dead air whenever Claude checks table availability through a tool. Some say "hello?" and hang up.

The application can fill this gap itself. In a voice product, it can play a short spoken holding phrase when a tool call starts. The developer might have the assistant say "Let me check that evening for you" the moment the availability call begins.

The restaurant's staff dashboard has the same silence in visual form. There the equivalent is a status line naming the current tool, such as "Checking availability".

Both techniques cover the same empty stretch as the `display` field on the thinking configuration, which decides what streams while the model thinks, but they work from the application's side. They change how the wait feels, so the developer measures how soon the caller first hears something.